A teaching fellow who has just joined a law school clinic is browsing the folders of its AI plugin. He wants to work out how the directories relate to what students type, and which file holds the professor's settings.

In the legal-clinic plugin of Anthropic's claude-for-legal repository, the mapping is direct. Every folder under `skills/` doubles as a slash command of the form `/legal-clinic:<skill>`. Part of the layout looks like this:

```
legal-clinic/
├── CLAUDE.md
├── skills/
│   ├── cold-start-interview/
│   ├── draft/
│   ├── memo/
```

Following that pattern, the `draft/` folder is the command `/legal-clinic:draft`.

The `CLAUDE.md` file is the professor's clinic configuration. It is written by the cold-start interview, the professor's one-time setup covering practice areas, jurisdiction, supervision style and seed documents.